The engineering lab that Halima administers sits on a restricted network segment where `downloads.claude.ai` is unreachable. She still has to put Claude Desktop for Claude for Government on the lab's Windows workstations, and the standard package expects to fetch some components from that host.

The Claude Desktop offline installer is built for such networks. It includes the components that the app would otherwise download from `downloads.claude.ai`, so Halima deploys it in place of the standard package. Two follow-ups apply. Any workstation that already has the standard package needs the separate procedure for replacing the standard package with the offline package on Windows. And if she wants devices on that network not to update themselves, she handles that by following the Claude Desktop guidance on automatic updates.